A train/test split for a hillclimb divides an eval's cases into a train set, used to guide iterative changes to the system, and a held-out test set. The split must be drawn at random and stratified by `tags[0]`, the first tag on each case. Baseline score must never determine which side a case lands on. Following this rule in a Claude API eval keeps train and test the same population.